**Why would the QuickBooks sales-by-product numbers be so much smaller than the income on my P&L?**

Anthropic's Small Business plugin covers this in Trap 5 of its QuickBooks report traps file (small-business/shared/quickbooks-report-traps.md in the anthropics/knowledge-work-plugins repository). The file warns that the connector tool `qbo_accounting_get_sales_by_product_summary` can cover only a fraction of revenue. Income booked without product detail never appears in it. The file's examples of such income are deposits, journal entries and café takings, and it describes that revenue as invisible to every product-level view. A gap between the two figures can therefore mean that much of the income was recorded with no product attached.